**Checking how ready MCP SDKs are for a specification release**

Anyone who wants to know which SDK versions support an upcoming Model Context Protocol (MCP) specification, how they fared on conformance, what gaps remain, who owns those gaps, and when they are expected to be resolved can find it in one public place. SDK maintainers hand conformance results and any outstanding blockers to the release managers, and the release managers keep the record. SEP-3398, the MCP process proposal accepted 2026-10-14, calls that record the readiness summary.